**`onFailure`, timeouts, and invalid output in Claude Code hooks**

The `onFailure` field on a Claude Code hook covers timeouts and bad output as well as crashes. A hook that reaches its `timeout` has failed, and so has one whose JSON output can't be parsed or doesn't pass schema validation. Plain text on a command hook's stdout is not a failure. With `"onFailure": "block"` (v2.1.295 or later, v2.1.328 or later for `mcp_tool` hooks), these failures block the action. In Code Mode, timeouts on `PreToolUse` work differently.